**Diagnose first, because relinking pauses billing**

Unlinking and reapproving stops billing through a customer's connection until the new code exchange succeeds, and it takes time from someone in the customer's organization. When refreshes break, two explanations must be eliminated beforehand: a suspension, and a problem that originates with you. If neither applies, go ahead and link the customer again. This sequence covers a refresh that returned `invalid_grant` as well as a failed refresh after which you quit refreshing the customer. It applies to Linked billing under Claude Platform OAuth (beta).